**How should I decide which Claude model to use for routing support tickets? There are several and I don't know where to start.**

Weigh three things against each other: cost, accuracy, and response time. Ticket routing means having Claude read each support ticket and assign it a category, and the right model depends on how you trade off those three factors for your workload.

On the Claude API, Claude Haiku 5.5 (`claude-haiku-5-5`) suits the task because it is the fastest and most cost-effective current model. The larger Sonnet model is an option when the classification needs deep subject matter expertise, covers a large volume of intent categories, or involves complex reasoning.